An astronomy club's observing-planner bot should scroll to an empty reply card the moment an answer begins. Its developer currently creates the card on a timer after sending the question, and has no identifier to attach to it.

Claude Managed Agents live previews supply both the moment and the identifier. On a stream connection opened with `event_deltas[]=agent.message`, a previewed event begins with `event_start`. Its nested `event` object announces the `type` and `id` of the event that is coming:

```json
{"type": "event_start", "event": {"type": "agent.message", "id": "sevt_01abc..."}}
```

The bot reads `event.type` to confirm that a message is starting and keys the new card by `event.id`. The `id` is inside the nested object because `event_start` has none of its own. The `event_delta` events that follow and the final buffered `agent.message` carry the same value.